Three months of test runs have piled up behind a sheet-music transcription tool. Its developer assumed that finished runs would clear themselves out, and now finds old transcripts still there when she fetches the history.

That is how Claude Managed Agents (beta) works. A session is a running agent instance, and it is a stateful resource: its transcript persists until you delete it. Cleanup is in her hands, since sessions can be deleted through the API at any time. The scanned scores that she uploaded are handled on their own. Uploaded files are deleted separately from sessions, also at any time and also through the API. A tidy-up script for her test data therefore needs two steps, one that deletes the sessions she no longer wants and one that deletes the files she uploaded for them.